**Worked example: a Max subscriber changes her mind**

Priya pays for Claude Max and has left "Help Improve Claude" switched on for some time. This toggle determines whether Anthropic may use a consumer account's data to improve Claude. One evening she decides she would prefer it off, and she wonders whether it is too late to change.

It is not. Users of the Claude.ai consumer products, which include Free, Pro and Max, can always update their privacy settings to change this choice. If Priya later wants to switch it back on, the same option is open to her.

She only has her phone with her, so she uses the mobile route. She selects her name from the settings menu, selects Settings, selects Privacy, and clicks the button under "Help Improve Claude" so that it is off.

Next she considers the months of conversations already stored. From now on, Anthropic will stop using those earlier chats and coding sessions in future model training runs. Her data does remain part of any training that was already underway and of any model that has already been trained.

Finally, she notes one limit. Should Anthropic's safety classifiers flag any of her conversations, those may still be used despite the setting: for improving internal trust and safety models, detecting harmful content, enforcing policies, or advancing safety research.